**`serde_json::Value` as the target of `parse_output()`**

`serde_json::Value` is the annotation that makes `parse_output()` yield generic JSON in the Claude Rust SDK. The method belongs to the response from `client.messages().create(params).await?`, returns the structured output (the JSON that follows the request's schema), and can be followed by `?`. Generic JSON is a good match for a raw schema that has no corresponding Rust type.

```rust
let response = client.messages().create(params).await?;
let contact: Value = response.parse_output()?;
println!("{contact:#}");
```